**Why installing many skills does not fill the context**

An agent can have 20 skills installed without loading 20 complete sets of instructions when a conversation starts. The model begins with only names and descriptions, and the full instructions are paid for just when a skill gets used in that conversation. The result is a small base context, with specialized knowledge reachable when needed. Agent Skills achieves this through the loading strategy called progressive disclosure.